**Q: I read the plan for my QuickDesign video and typed "go". That covers the reference image too, so Claude can run straight through to the video render, right?**

No. Under the QuickDesign skill's confirmation rules, in the anthropics/claude-plugins-community repository, "yapalım", "go" or "proceed" said about the plan approves only the next concrete action, which is generating the image edit. It does not approve the rendered output, because you haven't seen that image yet.

Once the banana edit (a Nano Banana image edit used as a video reference) exists, the skill has the agent stop, show it to you and wait for your response before starting Seedance R2V, the reference-to-video step. That second pause is Gate 2, and your earlier approval of the plan summary at Gate 1 doesn't replace it.